An on-call guide for a hotel guest-messaging system needs a line for "we aren't allowed to do this." The author first writes a single entry under one status code, but the Claude API reports access problems in three ways.

| Situation | Status | Error type |
| --- | --- | --- |
| The credential's organization or workspace may not perform the operation | 403 | `permission_error` |
| The organization cannot use the model | normally 404 | `not_found_error` |
| The organization is not enabled for a beta header | 400 | `invalid_request_error` |

None of these is retryable, and each has its own next step. For the 403, check access and workspace settings in the Console. For the 404, call `GET /v1/models` to see the usable models. The 400 reads ``Unexpected value(s) `<value>` for the `anthropic-beta` header.``, and a beta value that does not exist returns that message too.